**The sign-in Claude Code needs on Google Cloud**

Signing in the gcloud CLI with `gcloud auth login` covers only the CLI itself. Claude Code on Claude Models on Google Cloud (Google managed) relies on a different sign-in, Application Default Credentials, which each person sets up for their own account:

```bash
gcloud auth application-default login
```

That command is also the remedy when Claude Code shows the message "Could not load the default credentials".